Between site visits, field technician Amara thinks of questions for Claude but is nowhere near her laptop. She thumbs notes into her phone with cold fingers and retypes them at her desk in the evening. Half of her crew carry iPhones and the rest carry Android phones, so she doubts one answer fits everybody.

The Claude Mobile Apps run on both iOS and Android, so the whole crew can install Claude on the phones they already have. The apps offer voice mode and dictation, which suit someone who would prefer speaking to typing. They also offer widgets and shortcuts. Amara's next step is to install the app for her platform and put her questions to Claude while she is still on site.